**`ripgrep was found only by name on PATH`**

The complete Claude Code refusal is `ripgrep was found only by name on PATH, and a search outside the working directory cannot apply your Read deny rules in that configuration`. It appears when Claude Code couldn't resolve the `rg` binary to an absolute path, so it declines searches outside the working directory that your deny rules wouldn't cover. Install ripgrep with your package manager so `rg` resolves to an absolute path on `PATH`, or keep searches under the working directory.